**Chamelio on the Claude Marketplace**

Chamelio describes itself as "an AI-native intelligence platform for in-house legal teams." Its entry on the Claude marketplace offers a connector, the link through which Claude works with a team's Chamelio account. The entry sums up the purpose in one line: "Search contracts, track and start legal workflows, and ask Chamelio's AI legal agent."

That line names three kinds of work. The first concerns documents, since the connector lets Claude search the team's contract repository. The second concerns process, as Claude can track legal requests and start new ones. The third is delegation, in which Claude hands a complex question to the AI legal agent that belongs to Chamelio.

Contract search works in two ways. Claude can look for a contract by its name, or it can search on structured fields. For the contracts it finds, Claude can read three kinds of information: extracted fields, summaries and attributes. A user who knows what an agreement is called can ask for it by name, and a user who does not can search on a field instead.

One condition has to be met before any of this is available. The connector requires Chamelio's MCP (Model Context Protocol) feature, and the organization's Chamelio admin is the person who turns that feature on.